**Q: I keep hearing about the Files API. What is it, in plain terms?**

It's the part of the Claude API that stores your files. Your app uploads a file one time, Anthropic keeps it, and you get back a short identifier called a file ID. From then on, each request sends that ID in place of the whole file.

Picture a company app that answers employees' questions about a long handbook PDF. Without the Files API, the app sends the entire handbook along with "How many vacation days do I get?" and again with every later question. With the Files API, the handbook is uploaded once and each request carries only the file ID and the new question. The handbook still counts as input tokens in each request.